# Decision Guide: Breakout Room Requests from Zoom Component View Users

The partner-built Zoom plugin in Anthropic's knowledge-work-plugins repository recommends a two-step answer pattern for breakout room questions in the Zoom Meeting SDK for web. It appears in the plugin's Component View breakout rooms reference. Component View is the view that uses `ZoomMtgEmbedded`, and Client View is the one that uses `ZoomMtg`.

**Is the user on Component View?**
If so, find out what they are after. They may want to automate breakout rooms, or the built-in UI may be all they intend to use.

**Do they need automation?**
If so, identify the exact SDK version and the view. After that, confirm that the API they need exists for that view.

**Have they found a breakout room method in an example?**
Check which view the example belongs to. The reference observes that Client View examples often show breakout room API methods on `ZoomMtg`, and it cautions against assuming parity between views. The API must be confirmed for the view the user actually has.

**Which file answers the remaining question?**
The reference names three places to look next:

- To consult the feature support table or the Component View reference, open `meeting-sdk/web/component-view/SKILL.md`.
- To see Client View examples, open `meeting-sdk/web/client-view/SKILL.md`.
- To read breakout room notes that apply across platforms, open `meeting-sdk/references/breakout-rooms.md`.